monday agents work inside projects, boards, docs and meetings, and they use the owners and deadlines of those items as context. Anthropic listed them among the productivity apps added to Claude Marketplace on November 4, 2026. According to Anthropic, they help PMO (project management office), IT, marketing, finance and operations teams control what AI can access, approve and spend.